Kofi put the MCP Inspector's web client behind his team's internal hostname. He added just that one address to the list of permitted origins, expecting it to join the built-in entries, and an address he had used before stopped being accepted.

The cause is how the MCP Inspector web backend treats `ALLOWED_ORIGINS`. The variable is a comma-separated origin allow-list, and it replaces the default list instead of merging with it. Once Kofi sets it, the origins he wrote are the list.

The fix is to name every origin he opens the UI from, the new one and the local one alike, separated by commas:

```bash
ALLOWED_ORIGINS="https://inspector.example.com,http://127.0.0.1:6274" mcp-inspector --web
```

Here `127.0.0.1` is the default bind host and `6274` is the default web UI port.